Wei watches his plan usage closely. When he casually asks Claude to look over his changes in Claude Code, Claude sometimes launches a full `/code-review`, which counts toward his usage like the rest of the session. He wants reviews only when he types the command himself.

A `skillOverrides` entry does that. Wei adds it to a Claude Code settings file such as `~/.claude/settings.json`:

```json
{
  "skillOverrides": {
    "code-review": "user-invocable-only"
  }
}
```

With `code-review` set to `user-invocable-only`, Claude no longer starts the review on its own. Scheduled tasks are blocked from starting it too, so a session-scoped scheduled task with `/code-review` as its prompt won't run the review. The command itself stays available, and Wei can still type `/code-review` at the prompt whenever he wants one.